**A unique value is already taken**

Imagine submitting a value to the Claude API that must be unique, only to find it in use already. Or picture a resource being changed by someone else at the same time as your request. Either way, your request disagrees with the resource's current state. Fix the disagreement, then send the request again. The API labels this situation HTTP 409, with the type `conflict_error`.